# Kickoff meeting notes: what changes when our Claude organization gets ZDR

**Topic:** side effects of a legacy zero data retention (ZDR) arrangement, under which Anthropic does not store prompts or responses at rest after the response returns, apart from legal or misuse exceptions.

**1. Which workloads this concerns.** Priya listed two: the main product on the Claude API (`api.anthropic.com`) and a batch of internal tools on Amazon Bedrock. Anthropic processes data for the first, as it does for Claude in Microsoft Foundry, Claude Platform on AWS and Claude Models on Google Cloud (Anthropic managed). On Bedrock, and likewise on Claude Models on Google Cloud (Google managed), the cloud provider is the data processor. Priya will read Bedrock's retention and compliance documentation for its equivalent controls.

**2. Where the request goes.** For the Claude API it goes to the Anthropic sales team through claude.com/contact-sales. Tomás asked about other platforms. An Anthropic account representative handles Claude Platform on AWS and the Anthropic-managed Google Cloud offering, while Foundry customers follow that platform's separate Legacy ZDR guidance, which also says where ZDR is enabled.

**3. Front-end impact.** The dashboard calls Claude from browser code today. That will break, because the Claude API turns away cross-origin (CORS) requests from ZDR organizations. Tomás will move the calls to our back end first.

**4. Compliance API impact.** Lena pulls local session transcripts (sessions on users' machines) through the Compliance API. Any local session for which ZDR is in effect will be absent, since it is never captured. She noted the contrast with HIPAA readiness, where capture is limited to Cowork and Claude Code local sessions and their transcripts are stored for 30 days.